**A tutoring session that keeps quoting one chapter**

A study app on the Claude Messages API sends the same textbook chapter as a citable search result while a student asks question after question. Resending it uncached repeats the cost and the wait each time. The chapter can be cached for reuse across those requests without giving up citations, provided it meets prompt caching's minimum cacheable length and other requirements. Both settings live side by side on the `search_result` block, and the one that enables reuse is `cache_control`:

```json
"citations": { "enabled": true },
"cache_control": { "type": "ephemeral" }
```